**Where to find working Terraform configurations for Anthropic resources**

Someone who wants a full, runnable starting point for managing Anthropic resources with Terraform can copy one from Anthropic's provider repository. The configurations come in two sets, one for the organization (workspaces, members, service accounts) and one for Claude Managed Agents (agents, environments, memory stores and related resources). Every one of them is complete and meant to be copied and run. They live under `examples/` in anthropics/terraform-provider-anthropic, the repository of the Anthropic Terraform provider, which is in public beta.